**`default_config` and `configs` in an `mcp_toolset`**

An `mcp_toolset` in the Claude beta Messages API configures the tools of one MCP server through two optional fields. `default_config` holds the default configuration applied to all tools from that server. `configs` is a map keyed by tool name, and each entry overrides the settings for that specific tool. The two fields accept the same pair of optional booleans, `enabled` and `defer_loading`.

```json
{
  "type": "mcp_toolset",
  "mcp_server_name": "inventory",
  "default_config": {"defer_loading": true},
  "configs": {"lookup_item": {"defer_loading": false}}
}
```